Working out what percentage of a cell's counts is mitochondrial first requires picking out the mitochondrial genes, and their names differ between mouse and human. MT-ND1 and MT-CO1 are human examples, while mt-Nd1 and mt-Co1 are mouse examples. The species-specific patterns are therefore 'MT-' at the start of a human gene name and 'mt-' at the start of a mouse one, as listed in the scverse quality control guidelines of the single-cell-rna-qc skill in Anthropic's knowledge-work-plugins repository.